Quality inspectors at a ceramics factory get reports from an assistant whose instructions are revised now and then. The Ruby developer wants each run to state explicitly which revision it starts from, and to carry a readable name. So far both are scribbled into a spreadsheet.

Claude Managed Agents covers this at session creation. Agents are versioned, and `client.beta.sessions.create` accepts either a bare `agent: agent.id` or a typed hash that names both the ID and the version. The same call also takes a `title:` string and `async_tools: {type: "enabled"}`.

```ruby
session = client.beta.sessions.create(
  agent: {type: "agent", id: agent.id, version: agent.version},
  environment_id: environment.id,
  async_tools: {type: "enabled"},
  title: "Quickstart session"
)
puts "Session ID: #{session.id}"
```

Here `agent` comes from `client.beta.agents.create` and `environment` from `client.beta.environments.create`. The agent has to exist before the session starts. The factory would swap the title for something like a kiln batch name.